**Data freshness in the Usage and Cost Analytics API**

The Usage and Cost Analytics API (beta) is one of the tools a platform uses to monitor customers under Anthropic's linked billing, the beta feature that bills a customer's linked Claude Console organization directly. Its data is not immediate. It typically refreshes within four hours, and the refresh can take up to 24 hours. A platform that groups results by `user_profile_id` should expect a customer's most recent requests to appear after that delay.